Five million cells is the most that Office reads from a single range. Any Excel sheet above that size already passes the limit for one read, and attempts to read a bigger range can fail. Since Claude for M365 works inside Excel and sends its steps to Office, this 5,000,000-cell ceiling applies to the reads made on Claude's behalf.